## Decision guide: two MCP errors where Claude Code won't use OAuth

Claude Code has two MCP error messages that both rule out OAuth, for unrelated reasons. The wording tells you which path to follow.

**The message says `is Anthropic-hosted and doesn't support local OAuth`.** You see this in the `/mcp` panel or from `claude mcp login` when the server's URL targets an Anthropic-hosted connector host that signs users in through a third-party identity provider. `microsoft365.mcp.claude.com`, `gmail.mcp.claude.com`, and `gcal.mcp.claude.com` are among those hosts. The service belongs on claude.ai:

- Run `claude mcp remove <name>` first, since your own entry could hide the claude.ai connector that uses the same URL.
- Afterwards, connect the service at claude.ai/customize/connectors, using the same account as in Claude Code.
- Expect it to appear in Claude Code without further setup, provided the active authentication method is a claude.ai subscription login. The message itself notes that this requires `claude auth login`.

**The message says `Server rejected the Authorization header minted by the configured headersHelper`.** Here the server has a `headersHelper`, a command that supplies its `Authorization` header, and the server answered the connection with HTTP 401 or 403. Claude Code marks the connection as failed. OAuth fallback is off for any server whose helper provides `Authorization`, so the thing to check is whether the helper returns a valid credential for that endpoint.

**Telling them apart.** The first error is triggered by the host in the server's URL and is solved by moving to a claude.ai connector. The second is triggered by a refused credential and is solved in the helper or its credential source.